Before a Unity app using the Zoom Video SDK initializes its wrapper or joins any session, it obtains a token, and the token comes from the backend. Wrapper initialization, event binding and the session join all sit later in the order. The Zoom plugin for Claude, a partner-built plugin in Anthropic's knowledge-work-plugins repository, places this backend request first in the document titled Unity Lifecycle Workflow.